A team building a restaurant-reservation agent enforces type checking in CI, and the untyped message lists in their hand-written browsing loop don't pass review. Claude Platform's SDKs supply the types for a loop around the browser toolset class (beta in Python and TypeScript) that runs without the SDK's tool runner. One type describes conversation messages and another describes `tool_result` blocks, the answers to Claude's calls.

Python imports both from `anthropic.types.beta`:

```python
from anthropic.types.beta import BetaMessageParam, BetaToolResultBlockParam

messages: list[BetaMessageParam] = [{"role": "user", "content": "Open example.com"}]
results: list[BetaToolResultBlockParam] = []
```

TypeScript reaches them through `Anthropic.Beta`, and adds `BetaToolUseBlock` to narrow the filtered calls, where `browser` is the toolset instance:

```typescript
const messages: Anthropic.Beta.BetaMessageParam[] = [
  { role: "user", content: "Open example.com" }
];
const results: Anthropic.Beta.BetaToolResultBlockParam[] = [];
const calls = response.content.filter(
  (block): block is Anthropic.Beta.BetaToolUseBlock =>
    block.type === "tool_use" && block.toolset_name === browser.toolsetName
);
```